**Is one human sign-off per Claude response enough, say by reviewing the screenshot that comes back once the actions have run?**

For consequential actions, that review comes too late. With the computer use toolset (`computer_toolset_20260801`), a model such as `claude-opus-5-6` can return a batch, meaning several `tool_use` blocks in one response, and a batch can finish an entire multistep action within that single turn. A click, some typing and a second click that agrees to terms of service could all be done before anyone sees the closing screenshot.

Put the confirmation inside the code that walks through the batch, so the check happens before each individual block runs. Financial transactions, accepting cookies and agreeing to terms of service are the kinds of actions to have a person confirm.